**Q: Since the agent writes the workflow in Claude Managed Agents, I guess I have no say in how the job gets divided up? I'd really like some control over that.**

You do have a say. In Claude Managed Agents (beta), a workflow is a program that the session's agent writes to run many agents and combine their results, and you can guide how a run of it does the work. Two examples are how the run splits the work and what it does when one of its agents fails.

The agent writes each workflow for the work that you describe, so state your preferences to it. For a contract review, you might say: "Give each contract to a separate agent. If an agent fails, continue with the rest and report which ones failed."